Reviewing a Gleap support queue means working out what needs attention now, seeing which themes it falls under, and settling who should take each ticket and at what priority. The Gleap plugin on the Claude marketplace has a skill for this, which does the finding and grouping and puts forward an assignment and priority per ticket as a proposal. That skill is `triage-inbox`, meant for when a user asks Claude to triage or to review the queue.